**Q: Delete a Memory: which headers?**

Three headers are defined for the Claude API's beta Delete a Memory endpoint (`DELETE /v1/memory_stores/{memory_store_id}/memories/{memory_id}`), and each one is marked optional:

- `anthropic-version` takes a string.
- `anthropic-beta` takes an array of AnthropicBeta values.
- `anthropic-workspace-id` takes a string.

For reference, the example requests set `anthropic-version: 2026-10-21` and `anthropic-beta: agent-memory-2026-07-22`. The example for Claude Platform on AWS also sends `anthropic-workspace-id`, filled from `$ANTHROPIC_AWS_WORKSPACE_ID`, while the examples for `api.anthropic.com` and Google Cloud don't send that header.